A fitness studio chain has a website, an iPhone app and an Android app, and Priya is the only developer maintaining all three. Marketing has asked her to get the company's referral program installed everywhere members sign up. She needs setup help that isn't limited to the browser.

The GrowSurf plugin in the Claude marketplace offers installation guidance for all three of her platforms. Its listing says: "Get installation guidance for web, iOS, and Android." GrowSurf is the service that the referral and affiliate programs run on, and the plugin lets Claude help build and manage them. Once the plugin is added and her GrowSurf account is connected, Priya can ask Claude for guidance on the website, then the iOS app, then the Android app.